A knitting pattern assistant talks through a sweater over dozens of turns, and its developer wants later requests to reuse the earlier conversation, reasoning included. She places a marker directly on the block that holds Claude's reasoning. The Claude API replies with a 400 `invalid_request_error`:

```text
messages.{i}.content.{j}.thinking.cache_control: Extra inputs are not permitted
```

The marker is a cache breakpoint, the `cache_control` field used for prompt caching. A thinking block can't have one.

Her goal is still reachable. Put `cache_control` on a later block, such as the `text` block that follows the thinking, and the thinking before that block is cached with it. To keep getting cache hits, hold `thinking.type` and the top-level effort the same for the whole conversation, because both are part of the prompt that's cached.